A claim's deductible leaves towing and rental untouched in the desk_agent eval from anthropics/claude-cookbooks: step 9.6 takes it from the vehicle amount, and those two items are exempt from it. Towing itself is paid according to section 3.9 of the fictional Acme Insurance policy manual. Both the pointer to 3.9 and the exemption from the deductible appear in step 9.7 of the manual's desk settlement procedure for live calls.